"Is there a reward program for finding flaws here, and where are its rules written down?" Mei, a freelance security consultant, asked herself this before committing a weekend to examining the plugins that link @claude to services like BigQuery, Confluence and Google Drive.

The security policy of the anthropics/claude-tag-plugins repository answers under the heading "Anthropic Bug Bounty". According to that policy, Anthropic's Bug Bounty Program Guidelines are defined on its HackerOne program page at hackerone.com/anthropic. The repository's SECURITY.md file points to that page for the guidelines and does not spell them out itself, so Mei has to read them on HackerOne, where Anthropic's security program is managed.

She goes to https://hackerone.com/anthropic and reads the guidelines before she starts. The policy gives a separate link, to a HackerOne submission form, for reporting a validated vulnerability in the repository's functionality.